A game developer drafts a quick test for his Claude Code plugin. He writes only the prompt, planning to read Claude's reply himself and add scoring later. The test refuses to load, and the error mentions a file he never created.

In `claude plugin eval` (Claude Code v2.1.269 or later), a case without at least one grader fails to load with an `invalid case.yaml` error that names `graders`. A grader is a pass/fail check on what Claude produced, such as a regex over the reply, whether a tool was called, or a rubric that a second model judges.

He fixes it by adding a file at `graders/<name>.md` in the case directory, with the type and options in frontmatter and the rubric in the body. Alternatively, `claude plugin eval init` asks about the plugin, proposes cases and graders, tries them, and writes the files.